**Is there anything for Claude Code that helps with hooking Spark up to data sources in Oracle's AI Data Platform Workbench?**

Yes. Oracle AI Data Platform Workbench Spark Connectors is a plugin for Claude Code, and it is listed in the Claude plugin marketplace on claude.com. What it provides is a set of connector skills: Spark connector guidance for Oracle AI Data Platform Workbench, organized by data source. The listing describes coverage of Oracle, OCI, SaaS, JDBC, object storage, streaming, REST, Excel and multi-cloud data sources, so it reaches systems outside Oracle's own products as well.